**Lesson: what a schema leaves unsaid, and how `input_examples` fills it in**

A tool definition on the Claude API has a name, a description and an `input_schema`, the JSON Schema for its inputs. A schema states what is permitted. The `input_examples` field adds sample inputs that show Claude how to call the tool: when an optional parameter belongs, which formats to use and how to structure nested inputs.

```json
{
  "name": "get_weather",
  "description": "Get the current weather for a location",
  "input_schema": {
    "type": "object",
    "properties": {"location": {"type": "string"}, "unit": {"type": "string", "enum": ["celsius", "fahrenheit"]}},
    "required": ["location"]
  },
  "input_examples": [{"location": "San Francisco, CA", "unit": "fahrenheit"}, {"location": "New York, NY"}]
}
```

Here `location` is required and `unit` is optional. One sample includes `unit` and the other omits it, and both write the location as a city and state.

Four points govern the field.

- **Setup.** It is a plain field on a normal `tools` entry. The MCP connector needs a beta flag, but `input_examples` needs no beta header and no beta namespace.
- **Scope.** User-defined tools and Anthropic-defined client tools accept it. Server tools, the computer use toolset and the browser use toolset do not.
- **Correctness.** A sample that violates `input_schema`, such as one with `"unit": "kelvin"`, usually draws a 400. The check is not guaranteed and may not run when the schema uses `pattern`, for instance, so the developer should validate each sample.
- **Cost.** Samples count toward prompt tokens. One with a few flat values adds about 100, and one with nested objects adds about 200.